**My browser is Chromium-based, so Chrome extensions usually work. Can I put Claude in Chrome on it, or on my phone? What's the install process?**

Claude in Chrome needs Google Chrome itself. It is not supported on other Chromium-based browsers or on mobile devices. You also need a paid Claude plan. To install it:

1. Open a Google Chrome window and find Claude in Chrome in the Chrome Web Store.
2. Click "Add to Chrome."
3. Sign in with your Claude account credentials when prompted.
4. Pin the extension by clicking the puzzle piece icon, then the thumbtack next to "Claude."
5. Grant the permissions that let Claude interact with your browser.

The Claude icon then appears in your Chrome toolbar, and clicking it opens the side panel.